A grocery delivery startup is moving its substitution agent to Claude Models on Google Cloud (Anthropic managed). The migration checklist has two open lines: which credential the worker should hold, and how the in-house stock checker returns its answers.

On this platform, a Managed Agents (beta) self-hosted worker is one you write yourself, and it uses Google Cloud credentials instead of the environment key. The checklist's environment key line is replaced by those credentials.

The stock checker is a custom tool, meaning a tool your own code runs. The agent emits an `agent.custom_tool_use` event and waits, and the startup's worker must send each result as a `user.custom_tool_result` event. A worker you write should also act on each custom tool call's permission outcome, as the SDK worker does in certain SDK versions.